**Q: I'm fairly new to MCP. My server needs a language model to generate some text, and an older tutorial says to use Sampling for that. Should I follow it?**

For a new server, no. Sampling was deprecated in revision 2026-07-28 of the Model Context Protocol (MCP) specification under SEP-2577, so it is scheduled for removal and new implementations should not add support for it. The migration suggested in that revision was to integrate directly with LLM provider APIs, which means your server calls the model provider's API itself when it needs generated text. Servers that already use Sampling can keep running for now, since the feature remains fully functional throughout the deprecation window.